`default` is the Claude Agent SDK permission mode with standard behavior: the mode itself auto-approves nothing. A tool call that needs approval and matches no allow rule triggers the app's `canUseTool` callback, the function that handles calls still awaiting approval. Approval can come from an allow rule, a hook, that callback, or a permission prompt tool. Without approval from one of those four, Claude Code denies the call.